An application still on a 4.x Claude model can get validated tool inputs with `claude-opus-4-8`, `claude-opus-4-7`, `claude-opus-4-6`, `claude-opus-4-5-20251101`, `claude-sonnet-4-6`, or `claude-haiku-4-5-20251001`. The 5.x choices are `claude-opus-5-6`, `claude-opus-5-5`, `claude-opus-5`, `claude-sonnet-5-6`, `claude-sonnet-5-5`, `claude-sonnet-5`, `claude-haiku-5-5`, `claude-fable-5-2`, `claude-fable-5-1`, `claude-fable-5`, `claude-mythos-5-2`, `claude-mythos-5-1`, and `claude-mythos-5`, and `claude-mythos-preview` qualifies as well. Every model named here supports strict tool use, the Claude API feature that a tool definition enables with `strict: true`.